**A listed SSH connection that Claude Desktop refuses**

A user can see an administrator-provided SSH connection in the Claude Desktop environment picker and still be refused when connecting. This happens when the connection's hostname, once resolved, has no match in `sshHostAllowlist`, the list of allowed hosts. Appearing in the picker only shows that the connection was defined. The key that defines it, `sshConfigs`, lists connections and has no power to turn on SSH remote sessions.